Sheet-music search results are bulky, so the maker of a choir repertoire assistant marks each `tool_result` with `cache_control`, setting a cache breakpoint for prompt caching. On Claude Haiku 4.5 through the Claude API, the cache still misses whenever the choir director types a reply.

The breakpoint can't prevent this. A thinking block, Claude's reasoning before the search call, sits ahead of the result and is cached as part of the content before that breakpoint. Claude Haiku 4.5 keeps only the thinking of the turn in progress, so the director's text message removes the block. The messages cache misses from that point on, and the marked result lies after it.

Marking the thinking block isn't possible, because it can't have `cache_control`. The fix is to keep the blocks: change the default with thinking block clearing, or use a model that keeps all earlier thinking, such as Claude Haiku 5.5.